A research agent that drafts market reports seems to store its entire conversation afresh on every step. On each Claude API request, `usage.cache_creation_input_tokens` (tokens written to the prompt cache) is near the full conversation size.

There are two kinds of cause. The prefix may be getting rewritten upstream of the breakpoint, the position where `cache_control` marks the end of cached content. Or the cause is one that neither payload diffing nor cache diagnostics, the opt-in server-side comparison available on some platforms, can localize. Two cases show nothing in those tools:

1. Thinking is enabled on a model that strips prior-turn thinking blocks, so invalidation happens server-side.
2. A single turn appends more than 20 positions, pushing the previous cache entry out of the 20-block lookback window. Parallel tool-call runs collapse to one position.

Rule these out first by checking the model and the turn shape, then diff the payloads.